**Case study: three failed attempts to test Inference hooks from a laptop**

A developer built an AI security server, the service that gives Inference hooks its allow or deny verdicts, and sat with an Owner of their Claude Enterprise organization to try **Test connection** before deploying it.

**Attempt one** pointed the endpoint at `localhost`. The result was "Private or internal IP", which appears when the host written in the URL is `localhost`, an IPv6 address, or a private or internal IP address.

**Attempt two** used a company hostname whose DNS record led to a private address. This time the result read "Transport error". A name that resolves to a private address is reported in that category, alongside failed DNS resolution, TLS handshakes and connections.

**Attempt three** never ran. The developer proposed ngrok, and the Owner pointed out that reverse-tunnel hosts aren't supported: Anthropic's network policy blocks ngrok and similar services.

The pair then deployed the server on a domain the company controls, with an `https://` URL on port 443 and a publicly routable host. They confirmed that it answered directly with HTTP 200, since a redirect is never followed and is treated as a failure.

For later tests they wrote down the other results that point at the URL or the server's reply:

- "URL rejected": the URL failed a structural check, so use `https://` on port 443.
- "Timeout": no verdict came back within the timeout.
- "Non-200 status": the server replied with some status other than 200.
- "Unparseable response": a reply arrived, but its body wasn't a valid verdict.